An engineer maintains a product catalog assistant that runs on `claude-opus-5-6`, reads photos by URL, and calls an inventory MCP server. Claude API responses report discarded thinking, yet a diff of two requests shows identical text.

The report is an `input_transformations` entry with reason `prefix_binding_mismatch`, returned under the beta header `thinking-binding-controls-2026-08-01`. It means the content ahead of a preserved thinking block no longer matches what the block recorded. When `system`, `tools`, and `messages` look unchanged, three less visible causes remain:

- An image or document URL stayed the same while the content behind it changed.
- An MCP server changed its list of tools.
- A thinking block was left out, moved, or put back.

Here the engineer should check whether a product photo was replaced at the same address, whether the inventory server's tool list changed, and whether the history code handles thinking blocks consistently.